**Fathom in the Claude Marketplace**

Fathom is a plugin listed in the Claude marketplace on claude.com, at claude.com/marketplace/plugins/fathom. The full title of its listing is "Fathom – Your Meeting Intelligence Layer", and the line beneath that title reads: "Your meeting notes, transcripts, and context – now part of every Claude conversation". The page carries an "Add to Claude" link that opens in a new tab.

The plugin's subject is the record that meetings leave behind. According to its listing, Fathom gives access to three kinds of material from a user's meetings: summaries, transcripts and action items. The listing names two purposes for that access. One is asking questions about the meetings. The other is building deliverables, meaning finished pieces of work, that are "grounded in what was actually said on your calls."

The listing closes its description with three short claims about how the plugin changes a user's routine: "No copy-pasting summaries. No context switching. Just better outputs, faster." The first says that a user does not have to move meeting summaries by hand. The second says that the user does not have to switch context to get at the material. The third promises an improvement in both the quality and the speed of the results. These are the Fathom listing's own statements about the plugin, and they are best quoted as its claims.